Validating output in your own code is the approach for Claude Fable 5.2 and Claude Mythos 5.2 when the organization uses CMEK, short for customer-managed encryption keys. Any `output_config.format` or `strict: true` in those Messages API requests needs to be removed. Neither JSON outputs nor strict tool use can be used with these models under CMEK, as is also true for Claude Fable 5.1. Together the two unavailable capabilities make up structured outputs.